A contracts manager keeps her company's register of supplier agreements in HighQ and wants Claude to look up entries in it. Her register is an iSheet, one of the three kinds of HighQ content, alongside files and folders, that the HighQ plugin for Claude retrieves data from. The plugin's marketplace listing includes six tools for iSheets:

- `list_isheets`
- `list_isheets_with_configuration`
- `list_isheet_columns`
- `list_isheet_views`
- `list_isheet_audit_events`
- `search_isheet_items`

For finding particular agreements, `search_isheet_items` is the iSheet search tool, while the other five list iSheets, iSheets with their configuration, columns, views and audit events. The listing gives a contract register as one example of the data the plugin retrieves. All of this access is read-only and, the listing says, always follows her existing HighQ permissions.